Self-managed seat tiers in Claude for government, meaning the tiers an organization creates itself, draw from the credits in the billing account that the organization spends from. Requests from people on these tiers are refused in two situations: while that account has no credits, and while the organization has reached a spend cap. Make sure the billing account has credits before anyone is placed on such a tier.